Encrypted prompts, responses, and model reasoning (Sealed Safety Data) must go to storage you own when a workspace uses Enterprise Frontier Safeguards, Anthropic's beta feature. You have to choose a destination, and no option other than your own storage is offered. Of the two storage settings a workspace has on the **Enterprise Frontier Safeguards** card, one is **Safety Case and Transcript storage**, and the one that controls this destination is **Sealed Safety Data storage**.